`CLAUDE.md`, the markdown file that briefs Claude Code on a project, should omit four kinds of material:

- Full API documentation, since Claude can read the code directly.
- Changelogs or history.
- Anything already obvious from the file tree.
- Aspirational rules that the team does not actually follow.

Every line of the file is loaded into context on each request, and these categories are not worth including.